`status: "running"` on a `tool_result` block is what makes a tool call async on the Claude Messages API, meaning that Claude keeps working while the tool runs. The application sends this block as its answer to the call, then sends another `tool_result` with the same `tool_use_id` later. The tool's definition needs no edits.

```json
{ "type": "tool_result", "tool_use_id": "toolu_01", "content": "Started job 12. The tests are still running.", "status": "running" }
```

The later block carries the outcome:

```json
{ "type": "tool_result", "tool_use_id": "toolu_01", "content": "227 passed, 1 failed: test_login" }
```